# A conversation about an old KMS key and a retired EFS bucket

Priya was tidying AWS KMS keys. Tomas looked after the team's Enterprise Frontier Safeguards (EFS) setup, a beta feature, on Claude Platform on AWS. One key belonged to an Amazon S3 bucket that had been a workspace's customer-owned storage until a recent move.

**Priya:** No workspace uses that bucket, so I scheduled its key for deletion yesterday.

**Tomas:** Please reverse that today. The key has to stay enabled, with no deletion scheduled, for as long as we keep the bucket. Otherwise reads and writes start to fail.

**Priya:** I'll cancel it. Is that enough?

**Tomas:** No. AWS leaves the key disabled after you cancel, so enable it next. Had you merely disabled it, enabling would be the whole fix. The cancellation has to happen before the waiting period you picked runs out, which is between 7 and 30 days. Past that, KMS deletes the key and nobody can read what it encrypted.

**Priya:** Why keep the bucket at all?

**Tomas:** The Claude Console shows it as **Draining**, meaning a workspace used it before and none does now. In that state the bucket, its versioning, its lifecycle rules, its KMS key and its IAM roles all stay. The general rule is to keep an old bucket and Anthropic's access until two things hold: everything inside is past the retention period, and the bucket has left the **Storage destinations** list. Even then some objects remain in it.

**Priya:** When does ours leave the list?

**Tomas:** On Claude Platform on AWS, a storage destination can't be deleted once a workspace has used it. Ours will keep showing **Draining**, so we plan on keeping the bucket and Anthropic's access, and the key with them.